Tendai Demir maintains an internal dashboard for a logistics company, and one panel is supposed to show details about the single Claude model that the company's routing assistant runs on. Until now he has copied those details by hand into a config file, and he suspects the file has drifted out of date.

The Claude API has a beta endpoint built for this, called Get a Model. It is a `GET` request to `/v1/models/{model_id}`, and it returns information about one specific model, the one named in the path. Tendai's panel can call it when it loads instead of reading the hand-kept file:

```bash
curl https://api.anthropic.com/v1/models/$MODEL_ID \
    -H 'anthropic-version: 2026-10-21' \
    -H "Authorization: Bearer $ANTHROPIC_API_KEY"
```

He sets `MODEL_ID` to the model his assistant uses, and the response describes that model alone.